# Worked example: tracing an MCP connection failure

A developer's Model Context Protocol (MCP) server fails to connect to a client under protocol version `2026-07-28`. She works through the five standard checks.

First she reads the client logs. Second she confirms that the server process is running, and it is. Third she tests the server standalone in the MCP Inspector, the interactive UI that connects to stdio or Streamable HTTP servers, invokes tools, prompts and resources, and shows the notification stream. The tools respond there, so she turns to what the client sends.

The fourth check is protocol compatibility. She calls `server/discover`, which shows the protocol versions the server supports. Had the server returned an `UnsupportedProtocolVersionError` (`-32022`), the supported versions would have been listed in that error's `data` field.

The fifth check covers `_meta`, the fields attached to each request. Her client's requests are being rejected with `-32602` (Invalid params). That code is returned for many kinds of malformed input, so she inspects the request itself. Every request must carry `io.modelcontextprotocol/protocolVersion` and `io.modelcontextprotocol/clientCapabilities`, and hers lacks the second. She adds it, along with `io.modelcontextprotocol/clientInfo`, which clients should include as well.

One tool still fails, this time with a `MissingRequiredClientCapabilityError` (`-32021`). The error names the missing capability: the server needs elicitation, and the request's `clientCapabilities` did not declare it. She compares the request's `_meta` with the `server/discover` response to verify that both sides declared what she expects.